No automatic reminder arrives for an open Safety Case that lacks a file in the Case bucket (the bucket in your cloud account that can receive Safety Case files from Anthropic). A team that acts only when a Safety Notice, a message from Anthropic, shows up can therefore overlook a case that's waiting for its response. Finding new cases promptly takes a regular check of the Safety Cases API, the beta part of the Compliance API that lists them.